Before evaluating the Text-to-SQL with Claude cookbook from Anthropic's claude-cookbooks repository, a system must have both node.js and npm, since these are prerequisites for Promptfoo, the evaluation tool the cookbook relies on. Two ways of getting promptfoo exist: installing it through npm, or running it directly through npx. Of those two, the cookbook's evaluation README chooses npx.